A freelance translator uses an AI assistant in her Google documents on a plan she bought for herself. A client has now invited her to work under the client's company plan as well, and she is curious which documents describe how data is handled in each case.

For Claude for Google Workspace, the beta add-on for Google Docs, Sheets and Slides, the answer depends on the type of plan. On consumer plans, data is handled according to Anthropic's Privacy Policy. On team and enterprise plans, data is handled according to Anthropic's Commercial Terms and DPA. The translator would therefore read the Privacy Policy for her consumer plan, and the Commercial Terms and DPA if the client's plan is a team or enterprise one. More about the add-on is in the Help Center article "Use Claude for Google Workspace."